**Creating and maintaining business hours in Zoom Contact Center**

New business hours are created in the Zoom Contact Center API by a POST to `/contact_center/business_hours`, the operation `businessHourCreate`, and existing ones are listed by a GET there, `listBusinessHours`. Changing or removing an entry needs its ID in `/contact_center/business_hours/{businessHourId}`: PATCH updates it (`businessHourUpdate`), DELETE removes it (`businessHourDelete`) and GET fetches it (`getABusinessHour`). The endpoint inventory of the Zoom plugin for Claude files these five operations under Operating Hours.